An internal web form at a book publisher lets editors type in plugins for Claude to use in Slack. One editor enters a plugin's friendly name, and the backend's call returns `400` with no error code. The developer's generic retry loop resends it and fails the same way.

The backend calls the Claude Tag API, a beta for Claude Enterprise organizations only. There, a `400` with no error code means that the input is invalid, or that the operation doesn't apply to this channel, workspace, Bundle or organization. The remedy is to correct what the message names.

Plugins and repositories belong to a Claude Tag Bundle, and these are invalid in a Bundle request:

* A repository entry in none of the accepted repository entry forms
* An unknown field in a plugins request
* An added plugin entry that isn't a plugin ID

The form should submit plugin IDs.